Referring to one workspace in an IAM policy for Claude Platform on AWS starts from an ID already used in requests: the `wrkspc_...` value in the `anthropic-workspace-id` header. It goes after `workspace/`. The region segment, which is never empty, carries the workspace's bound region, and the account ID follows it. Together they form the workspace ARN:

```text
arn:aws:aws-external-anthropic:{region}:{account-id}:workspace/{workspace-id}
```